**Keeping a human check on automated fixes**

Developers who let Claude repair production errors automatically still get to inspect each change before it is merged. The automated debugging workflow provides that check by committing its fixes and opening a pull request without being prompted, so the changes arrive ready for review. One configuration item makes this possible: the GitHub Action must be granted proper repository write permissions. The step is named pull request creation.